**Q: I assumed you'd need a Claude account, maybe even a Team or Enterprise plan, to look at Explore at all. Is that how it works?**

Not for the public version. Besides the Explore page where Team and Enterprise users find artifacts their coworkers share, Claude has a public Explore page. Anyone can browse that public page without logging in. It has a regional limit, though: Anthropic's changelog entry of December 9, 2026 says the public page isn't available in the EU or UK. The coworker-sharing side of Explore, which covers artifacts like dashboards and calculators, is in beta for eligible Team and Enterprise plans.